**Does my harness modify earlier turns?**

An agent harness for Claude Fable 5.1 may change history in ways that invalidate thinking blocks, since the Claude API's prefix check needs everything ahead of a block to stay the same. One test is a direct comparison: record the exact requests from several ordinary turns and verify that each matches the one before it, apart from the newly appended turns. The other test uses the API. Send the `thinking-binding-controls-2026-08-01` beta header, run a session with `prefix_mismatch_behavior: "drop_block"` (under `thinking.block_binding`) so invalid blocks are dropped, and record `input_transformations` in your logs.